**What production should record to match the probe**

Diagnosing dropped reasoning in live Claude Haiku 5.5 traffic takes the same data as a preserved-thinking test on the Claude API. To place a request, store its conversation id, turn index and request id. To see what was checked, store how many thinking blocks it replayed and a client-side digest of `system`, `tools` and `messages`. To see the outcome, store the HTTP status, any 400 error text, each `input_transformations` entry and, when it arrives, the unpublished `anthropic-thinking-prefix-mismatch` header. This is the record that the Python script `drop_block_probe.py` keeps for every request.